The policy-diff skill of the regulatory-legal plugin in Anthropic's claude-for-legal repository is intended for use when a regulation has changed. Its description lists user phrases that call for it: "diff this reg against our policies", "which policy does this affect" and "gap analysis". It also applies when another skill, reg-feed-watcher, hands off a material item. The argument is a regulation's name or pasted regulation text or summary:

```yaml
argument-hint: "[reg name, or paste reg text/summary]"
```